Approval inside the Model Context Protocol (MCP) project is not enough to change how MCP is governed: LF Projects, LLC must approve the change as well. Someone looking for trademark usage guidelines, or for the other policies that cover MCP and its participants, finds them at https://www.lfprojects.org/policies/. The project itself is set up as "Model Context Protocol a Series of LF Projects, LLC".